**Q: What gets checked before the ad-manager skill publishes an ad?**

Three things, every time, under the Change Playbook of the ad-manager skill in Anthropic's small-business plugin. First, the destination link must work and go where the ad promises, since a broken link burns the whole budget on nothing. Second, every claim in the copy must be true, including prices, guarantees, response times and licenses; the playbook notes that the owner is legally responsible for what the ad says. Third, the copy must contain no claim the owner did not make. Claude is told never to invent a guarantee, a discount or a credential to make the copy stronger.